Provenance metadata is the information stored next to records exported from Anthropic's Compliance API to support chain of custody. It consists of four items: the source endpoint that the record came from, the query parameters used in the request, the timestamp of the export run, and a content hash computed for each record.